# Architecture decision record: one Terraform repository for two Anthropic organizations

**Status:** accepted (illustrative example)

**Context.** The company has a Claude Console organization and a Claude Enterprise organization. The Enterprise side uses Claude Tag in Slack, whose API is a beta offered to Enterprise organizations only. We want both described in one repository with the Anthropic Terraform provider.

**Decision 1: a provider block per organization.** The two organization types are separate, so a single block cannot stand for both. We use the provider's multiple identities and write two blocks.

**Decision 2: qualify the word "workspace" everywhere.** `anthropic_workspace` manages a Claude Platform workspace and has no connection to Claude Tag. `anthropic_beta_claude_tag_slack_workspace` manages a Slack workspace's Claude Tag settings. Comments, variables and pull requests must say "Platform workspace" or "Slack workspace".

**Decision 3: look things up with data sources.** Claude Tag code reads existing objects through the provider's eight data sources. For lists we use:

- `anthropic_beta_claude_tag_slack_workspaces` for our workspaces that are set up
- `anthropic_beta_claude_tag_slack_channels` for the channels set up in a workspace
- `anthropic_beta_claude_tag_bundles` for the organization's Bundles
- `anthropic_beta_claude_tag_bundle_targets` for one Bundle's targets, meaning its attachments to channels or workspaces

For a single object we use `anthropic_beta_claude_tag_slack_workspace`, `anthropic_beta_claude_tag_slack_channel`, `anthropic_beta_claude_tag_bundle` or `anthropic_beta_claude_tag_bundle_target`.

**Consequences.** Reviewers check which organization's provider block each new block relies on. They also reject any change that tries to hold Slack settings in `anthropic_workspace`, since that resource concerns Claude Platform only.